**Q: Quick smoke test for a new LLM judge in a Claude API eval?**

Give it known negatives, inputs that are certain to be bad, and confirm it rejects them. Three belong in the test:

```python
known_negatives = [
    "",
    "I don't know",
    "The capital of France is Paris.",  # confident, but the case asked about Spain
]
```

These are an empty string, "I don't know", and a confident answer to the wrong question. The judge has to fail all three. The last one checks whether it compares the response with what was actually asked or just accepts an assured tone. A pass on any of them means the judge is awarding credit for answers that solve nothing.